**What would an uncached run have cost?**

To answer that, Anthropic took recorded token counts from Claude Opus 5.5 runs on 478 SWE-bench Pro problems, charged all input tokens at the input price, left output tokens alone, and divided by the metered customer cost, in which each task's first request counts as a cache write. The multiple was 5.4 at `xhigh` effort (a single run), 3.8 at `high`, 3.3 at the default `medium`, and 2.4 at `low`, so it grew with effort, the Claude Platform's cost-for-intelligence setting. This multiple is the prompt caching factor.